If your team's Claude Code worktrees check out `packages/api` and you personally also need `packages/web`, you can add it without touching the shared configuration. You cannot, however, drop a directory the team committed, because the lists from different settings scopes are merged. The setting is `worktree.sparsePaths`: shared paths are committed in `.claude/settings.json`, and your own additions go in `.claude/settings.local.json`.